Picking the organization that will issue user profiles and enrollment links for end-customer zero data retention (ZDR) applications usually leads a Claude Platform vendor to the one already serving its customers. That choice works only when the organization is on the Claude API and has no HIPAA readiness. A vendor with no suitable organization asks its account team. The remaining requirement is a Verification Portal setting named **Customer use**.